**Three mistaken beliefs about the published material for Claude Fable 5.1**

Claude Fable 5.1 (`claude-fable-5-1`) is a legacy Claude model released September 1, 2026. Claude Mythos 5.1 offers the same capabilities, but only to organizations verified through Anthropic's verification programs. Each belief below sends a reader to the wrong address.

*Belief 1: "System card" is another name for "system prompt."* The names share a word, but they refer to separate documents on separate sites. The system prompt page is on platform.claude.com and contains prompt text. The system card is on www.anthropic.com and is a report on safety evaluations and deployment decisions. Their scope differs too: the prompt page is about Claude Fable 5.1, while the card also covers Claude Mythos 5.1.

*Belief 2: The prompt behind Claude Fable 5.1 on claude.ai is unpublished.* Anyone can read it in the Claude Platform release notes at https://platform.claude.com/docs/en/release-notes/system-prompts/claude-fable-5-1. That page shows the system prompt the model uses on claude.ai and in the Claude apps.

*Belief 3: Safety results for Claude Mythos 5.1 must be in a document separate from those for Claude Fable 5.1.* One card reports the safety evaluations for both models, and its address names the pair: https://www.anthropic.com/claude-fable-5-1-mythos-5-1-system-card. The same card goes beyond evaluations and also records the deployment decisions for Claude Fable 5.1 and Claude Mythos 5.1, so a reader who wants either subject for either model opens that single link.